A science teacher turned an SVG diagram of the water cycle into a PDF for a handout, and the result came out black. She still has a classroom sign and a set of reward stickers to make, and she wants to know what in Claude addresses this kind of job.

The SVG Logo & Icon Maker plugin includes a component called `svg-export`, and its description covers her case twice. It is meant to be used when an exported SVG came out black, as her diagram did. It is also meant to be used before drawing or converting an SVG that has to become a PNG, PDF or EPS file, for example a logo, icon, badge, sticker, label, sign or diagram. The timing matters for her remaining work: for the sign and the stickers, `svg-export` belongs ahead of the drawing or conversion.